**How `allowed_hosts` matching differs from tool domain matching**

`allowed_hosts`, the host list of a Claude Managed Agents cloud environment with `limited` networking (beta header `managed-agents-2026-04-01`), matches one exact host per entry unless the entry begins with `*.`. A domain entry on `web_search` or `web_fetch` is broader, since it covers its subdomains. As a result, the tool entry `docs.example.com` is not within `["example.com"]`, yet it is within `["docs.example.com"]` and within `["*.example.com"]`.